**I called `setMcpPermissionModeOverride()` before my MCP server had connected and got a `warning` back. Do I have to retry once it's up?**

No retry is needed. In the TypeScript Agent SDK (v0.3.187 or later, streaming input mode), this `Query` method resolves with `{ warning }` when Claude Code doesn't yet know a server by the name you passed. The override is stored anyway, and Claude Code applies it once a server with that exact name connects.

Treat the warning as a typo check and not as a failure. Compare the `serverName` you passed with the name you configured, since the stored override waits for an exact match. As with any such override, it takes effect only while the session is in `bypassPermissions` or `auto` mode.